**I'm making a slide that ranks coding models. Fine to mix Anthropic's cost-per-task SWE-bench Pro scores with leaderboard entries and the Opus system card?**

Keep them on separate slides, because neither mix is valid. Anthropic's cost measurements start from a 482-problem subset of SWE-bench Pro chosen to work with its evaluation harness, and those scores are not comparable to the public leaderboard.

The Claude Opus 5.5 system card is a different measurement too. Its SWE-bench Pro results come from runs at `max` effort on a different problem set, while the cost measurements for Claude Opus 5.5 cover `low`, `medium`, `high` and `xhigh`. Use the cost measurements as a guide for comparing Claude models and effort settings with one another, then confirm on your own tasks.